An application sometimes can't proceed unless Claude Fable 5.2 calls one particular tool right now, yet this model rejects forced tool choice, and editing earlier turns would invalidate its thinking blocks. Adding the instruction at the end avoids both problems and preserves prompt cache hits for prior turns. The added text identifies the tool, marks the call as required for this turn, and asks Claude to begin its response with it. It goes after the most recent `user` turn as a mid-conversation system message, where the platform offers them.